**How to start a Claude Code self-hosted runner when an Owner handed you the secret**

Self-hosted environments (public beta, Team and Enterprise plans) run Claude Code cloud sessions on your organization's machines through a process called a runner. Of the four manual steps (create the environment, start a runner, verify it, route a session), the first is already done if an Owner created the environment and gave you its secret. Begin at the second, on a Linux or macOS host with Claude Code v2.1.224 or later.

1. Make the directory for the secret. Writing under `/etc/claude` needs root.

```bash
mkdir -p /etc/claude
```

2. Save the secret. Run the command, paste the value, press Enter, then press Ctrl-D. Because `cat` reads from the terminal, the secret never lands in shell history, and the `umask` in the subshell leaves the file readable only by its owner.

```bash
(umask 077 && cat > /etc/claude/environment-secret)
```

3. Launch the runner. Replace `<writable-dir>` with an absolute path dedicated to the runner (not your home directory or a directory of your own clones, since the runner can overwrite or delete files there), and `<your-email>` with the address you use at claude.ai, so that the runner takes only your own sessions.

```bash
claude self-hosted-runner --environment-secret-file '/etc/claude/environment-secret' --base-dir '<writable-dir>' --lock-to-account '<your-email>'
```

4. Look for `Registered: runner_id=<runner-id>` in the output. The runner prints it once it has registered with the environment, and then it starts polling for work. Without access to the **Cloud environments** admin page, this line is your confirmation.

A runner launched with this command exits after serving one session, not after each turn. Run the command again after every exit to serve further sessions.